`POST /v1/organizations/users/{user_id}/sign_out` is a beta endpoint of the Claude Admin API. It signs a member of a Claude Enterprise (claude.ai) organization out everywhere and leaves their membership in place. Its effect differs from `DELETE /v1/organizations/users/{user_id}`, which removes the member from the organization.